Computer use is a client-side Claude tool and is eligible for zero data retention (ZDR), with restrictions applying to Covered Models. The screenshots, mouse actions, keyboard inputs and files of a session are captured and stored in your environment rather than by Anthropic. Anthropic does process screenshot images and action requests in real time as part of each API call, and the API and data retention policy governs retention for those requests.